A game tools programmer planned an inventory rewrite carefully, yet the finished work differs from the plan in places and he cannot tell why. Anthropic's Thariq Shihipar expects such departures. In "A field guide to Claude Fable 5: Finding your unknowns" (July 6, 2026), he argues that however much planning is done, unknown unknowns are always lurking, meaning things the person has not considered at all. An agent may discover while working that an edge case in the code calls for a different tack. His response is to ask Claude Code to keep a temporary file named `implementation-notes.md`, or an `.html` version, in which it tracks the decisions it makes. The stated purpose is learning for the next attempt. Had the programmer asked for that file, he would have a record of the choices made along the way.